Deciding where to put outbound effort across 700 accounts was a problem for Anthropic account executive Jared Sires, and an early experiment of his addressed it. Every morning Claude ranked the accounts by growth rate, working from product usage data drawn out of internal systems. "Each day Claude would give me a brief on who I needed to focus on based on how much they were using," he said in Anthropic's June 5, 2026 article. He set it up with Claude and Apps Script, Google's lightweight development platform.